**Questions and answers on reading a dcf-model workbook**

The dcf-model skill in Anthropic's anthropics/financial-services repository sets conventions for the discounted cash flow (DCF) workbooks that Claude builds with it.

*Where are the sensitivity tables?* They sit at the bottom of the DCF sheet, alongside the other valuation outputs. The workbook has two sheets: DCF for the main valuation model and WACC for the weighted average cost of capital calculation.

*How can a typed-in number be told from a formula?* Font color shows it. Hardcoded inputs, including stock price, shares, historical data and assumptions, are blue (RGB 0,0,255), and formulas and calculations are black (RGB 0,0,0). Green (RGB 0,128,0) marks a link to another sheet, such as a WACC reference. These colors are mandatory.

*Which rows hold the answer?* Under the default fills, outputs such as per-share value and enterprise value (EV) have black bold font on medium blue `#BDD7EE`. Section headers are white bold on dark blue `#1F4E79`, sub-headers and column headers are black bold on light blue `#D9E1F2`, inputs sit on light grey `#F2F2F2` or white, and calculated cells are white. Fill shows where a cell is, and font shows what it is.

*Can the fills look different?* Yes, since a user's template or explicit color preference always overrides the defaults. Otherwise the skill rules out green, yellow, orange and multiple accent fills.

*What shows that formulas are error-free?* The `xlsx` skill's `recalc.py` script returns JSON containing `status`, `total_errors` and `total_formulas`. A clean file reports "success". A file with problems reports "errors_found", plus an `error_summary` giving each error type's `count` and `locations`.